**Q: No Kubernetes cluster here. Is the Claude Enterprise MCP tunnel Helm-only?**

Helm is the route for Kubernetes. Without a cluster, you run the tunnel stack on a Linux host or VM with Docker Compose. Before starting, make sure you have:

- Docker Compose 2.24 or later on that Linux machine
- A user with access to Docker and `sudo`
- cosign 3 or later, which checks the release signatures and provenance
- OpenSSL 3

Run the setup commands in bash or zsh. The deployment is the engineer's half of the work, and an Owner (Owner or Primary Owner) does the steps in claude.ai, such as creating the tunnel and its tokens.